**I wrote `after_id` cursor paging for the Compliance API Activity Feed. Will it carry over to roles, groups and group members?**

It won't. The Activity Feed uses `before_id`/`after_id` cursors, while these directory lists use a token. List Compliance Roles, List Compliance Groups and List Compliance Group Members all accept the same `limit` and `page` parameters as the organization users endpoint. Each responds with a `data` array plus `has_more` and `next_page`. When `has_more` is `true`, send `next_page` back unchanged as `page`:

```bash
curl --fail-with-body -sS -G \
  "https://api.anthropic.com/v1/compliance/groups" \
  -H "x-api-key: $ANTHROPIC_COMPLIANCE_ACCESS_KEY" \
  -H "anthropic-version: 2026-10-21" \
  --data-urlencode "page=$NEXT_PAGE"
```

Here `$NEXT_PAGE` holds the token from the previous response. One paging helper can serve users, roles, groups and members.